**`usage.server_tool_use`**

`server_tool_use` is a field of the `usage` object in a Claude Messages API response. Its value is either a `ServerToolUsage` object or null, and it reports the number of server tool requests. The object holds two counters. `web_fetch_requests` gives the number of web fetch tool requests, and `web_search_requests` gives the number of web search tool requests. Both have a default of 0 and a minimum of 0. A value for a call with three searches and one fetch looks like this:

```json
{"web_fetch_requests": 1, "web_search_requests": 3}
```